**Q: Where do Anthropic staff go with everyday questions, like IT trouble or benefits?**

Anthropic described two kinds of help in its August 20, 2026 post on Claude Academy, both offered in addition to live and online instruction. First, all employees get Claude-powered tools, with Claude Tag as the named example, intended to give instant answers to virtually any question about the company, their job, or their specific onboarding plan. Second, Anthropic runs Claude-moderated Slack channels for IT, legal, and benefits, which the company says lets people focus on what matters most.